# Organization discovery in Claude Team and Enterprise plans

A company that already has a Claude Team or Enterprise plan can let employees find that organization themselves. The feature is called organization discovery. Someone who begins the Claude sign-up flow with a work email address can locate the company's existing organization and join it, rather than creating a separate personal account.

Two conditions govern whether discovery is available. It has to be enabled by an admin, and the organization cannot have single sign-on (SSO) enabled.

## Default settings

The starting state of discoverability depends on the plan and on whether the organization is new:

| Organization | Discoverability default |
|---|---|
| New Team plan | On, pre-selected during plan onboarding |
| New Enterprise plan | Off |
| Existing organization | Off |

Admins of an existing organization can switch discoverability on from settings at any time.

## What the person signing up sees

When the work email address matches a discoverable organization, the signup flow offers a choice between joining and continuing with a personal account. The result of choosing to join depends on how the organization handles requests. With instant approval, the person is added right away. Where an admin has to approve, the request is sent to the admin. While it waits to be approved or denied, the requester may continue with a personal account, provided that the setting "Restrict organization creation" is disabled.

An email domain can match more than one organization. If several organizations share the domain and all of them are discoverable, the person sees every one and picks which to join. Membership is not exclusive either: one person can belong to multiple Team or Enterprise organizations at the same time.